An Owner reviewing design systems that failed to move from standalone Claude Design to Claude may see an entry with no name and no owner. Owner status doesn't reveal it, so the Owner asks members to check their own design systems; whoever can edit one can fix file or size problems, guided by the short reason in the move results. Such an entry is one the viewer can't open, and it is labeled "Private."